**Q: Does prompting Claude Opus 5.6 to state its plan and give updates actually work, and what does it add to token usage?**

In Anthropic's testing it worked reliably, and the model used about 10 percent more output tokens. This is the system prompt text, intended for agentic coding:

```text
Before you start, tell the user in a sentence or two what you plan to do. While you work, give the user a short update alongside your next tool call whenever you start a major new part of the work, change your plan, or launch something slow.
```

With that text in place, Claude Opus 5.6 consistently shared its plan first. Without it, the model can start calling tools before telling the user what it intends to do.